**Q: What format rules does the Claude Tag API enforce on IDs that come from Slack itself? I'd rather catch mistakes before sending.**

Three checks apply to Slack's own ID, whether it's in a query parameter or under `slack` in a request body. The Claude Tag API, a beta for Claude Enterprise organizations only, returns `400` when the ID:

- Starts with the wrong letter. Slack's channel IDs start with `C` or `G`, and its workspace IDs start with `T`, or `E` for an Enterprise Grid. An API-issued `slch_` or `slws_` ID fails this check.
- Has anything other than capital letters and digits after its first letter, such as a lowercase letter or a space.
- Is longer than 32 characters.

Mirroring these three checks in your client catches such IDs early.